The teaser skill in the Investment Banking plugin (Anthropic's anthropics/financial-services repository) starts by gathering seven inputs for its anonymous one-page sell-side teaser. It collects a company description covering what the company does and how it makes money, the sector or industry, and the key financial metrics: revenue, EBITDA (earnings before interest, taxes, depreciation and amortization), growth rate and margins. It also collects the geographic footprint, 3-5 key selling points, the choice of what to anonymize versus disclose, and the target buyer audience, which can be strategic, financial, or both.